**The Claude marketplace shows "Verified" on the Microsoft Clarity Skills - Automations.app plugin. That refers to who the developer is, right?**

Yes. Verified is the plugin's developer tier in the Claude marketplace, and Verified plugins come from developers whose identity Anthropic has verified. For Microsoft Clarity Skills - Automations.app, the developer in question is Automations.app, which made this bundle of 14 Microsoft Clarity Agent Skills. The definition of the tier concerns the developer's identity, so the label says that Anthropic has confirmed who is behind the plugin.